**Where the BotFather token goes**

Fatima automates inventory reports for her family's hardware shop. BotFather has just handed her a long token for her new Telegram bot, the Telegram plugin is installed in Claude Code, and she doesn't know how to connect the two.

The plugin is a Claude Code channel, an MCP server that pushes messages into a running session (a research preview feature). It comes with a configure command, which she runs in Claude Code with her token:

```
/telegram:configure <token>
```

This saves the token to `~/.claude/channels/telegram/.env`. There is a second route: Fatima can set `TELEGRAM_BOT_TOKEN` in her shell environment before launching Claude Code.

Storing the token does not yet deliver messages. For that, she exits and restarts Claude Code with `claude --channels plugin:telegram@claude-plugins-official`.